**The 503 that should not be retried**

Hannah's deployment pipeline wraps every HTTP call in a helper that retries any 5xx response. It works well for most services, and she is about to use it for the step that creates a Workspace on the Claude API.

Create Workspace (`POST /v1/organizations/workspaces`) has one 503 that this helper must treat differently. When `error.details.error_code` is `workspace_created_incomplete`, the Workspace was created, but some of what the request asked for did not take effect, or may not have. The create request must not be sent again.

Instead, the error's `message` says what to do with the Workspace at `workspace_id`. Hannah adds a check ahead of her retry logic: on this code, the pipeline stops, records the `message` and the `workspace_id`, and passes them to someone who follows the instructions for that existing Workspace.